**Serverless Go handlers: how do I carry fallback progress from one invocation to the next?**

Store the index. The `BetaFallbackState` used by the Claude SDKs' client-side refusal fallback middleware (beta) lives only in memory, so another process can't see it. Its index is the position of the fallback entry that took over. Save that value with the conversation, then set it on a new state:

```go
saved := state.Index() // persist this

restored := &betafallback.BetaFallbackState{}
restored.SetIndex(saved)
// pass betafallback.WithBetaFallbackState(restored)
```

The name varies by language: `index` in Python, TypeScript, PHP, and Ruby, `Index` in C#, `Index()` and `SetIndex()` in Go, and `index()` in Java. A state used with a shorter fallback list raises an error, so check saved indexes when you trim the list.